**Q: I already use scVI and I'm fairly happy with it. What problems is sysVI supposed to solve that would make me switch?**

The sysVI reference in the scvi-tools skill of Anthropic's bio-research plugin describes sysVI, short for System Variational Inference, as an extension of scVI for three situations. The first is when batch effects are very strong, as happens when datasets come from different technologies. The second is when standard scVI over-corrects, so that biological signal is affected by the correction. The third is when you need to separate "system" effects from biological variation, where system effects come from technology, study or lab, and biological variation covers cell type, state and trajectory. For the same technology with different samples, the reference still recommends scVI.